**How many fixed headers can Claude send to one MCP server?**

Four is the most you can configure. When a remote MCP server needs several fixed values on each request, for example a key plus a routing header for a gateway, you enter each as a request header while adding the server to Claude as a custom connector. The **Add custom connector** dialog accepts up to four request headers for that connector.